**Review comments on a Claude Code plugin that ships one skill**

The plugin under review keeps its `SKILL.md` at the plugin root, marks the skill `disable-model-invocation`, and includes a slash command that requests a specific subagent model.

**On layout.** The root-level `SKILL.md` can stay where it is. Claude Code 2.1.221 (August 4, 2026) made `"."` a valid `skills` path, and its validation error for this layout began pointing authors to the plugin root. Set the path to `"."`.

**On naming.** Run `claude plugin validate` on 2.1.221 or later and read the warnings. That release added them for marketplace and plugin names that Claude Desktop's managed marketplace sync would reject.

**On invocation.** Tell users that they run this skill themselves. Claude is refused if it tries to invoke the skill, and 2.1.222 (August 4, 2026) improved the refusal so that Claude is told to ask the user to run it rather than reproduce its workflow.

**On the subagent model.** Don't assume the requested model always runs. If it is restricted, the parent model takes over. Version 2.1.223 (August 6, 2026) added a warning when that happens for slash commands, and also for forked skills, workflow agents and resumed background agents.

**On wording.** The prompts and tool descriptions are old. Check them with `prompt-audit`, the subcommand that 2.1.221 added to the `claude-api` skill to find patterns written for older models.